# Configuration review: a `toolPolicy` for the built-in Microsoft 365 server

An administrator of Claude Desktop on a third-party (3P) deployment submitted a policy for `microsoft365`, one of the MCP servers bundled in the app. Built-in entries accept the same per-tool `toolPolicy` as any managed server. The stated goal was to let Claude send Outlook mail without prompts.

| Tool key | Value |
| - | - |
| `outlook_*` | `"allow"` |

**Comment 1: the wildcard misses the goal.** `"allow"` on a wildcard such as `outlook_*` covers no write tool that asks by default.

**Comment 2: `"*"` would also miss it.** `"allow"` on `"*"` does cover write tools that ask by default, with two exceptions: a small set of irreversible GitHub actions, such as merging a pull request, and the Microsoft 365 tools that send mail, post in Teams, or create or change an event. Sending mail needs `"allow"` under the tool's exact name.

**Comment 3: know the baseline.** With no policy, the user is asked before each call to a built-in write tool. The exceptions are a task in Auto mode (where a safety classifier decides, from Claude Desktop 19.39161.1) and, for most Microsoft 365 write tools in Claude Desktop 20.12914.0 or later, a Code session in Auto mode or bypass permissions mode.

**Comment 4: use `"ask"` for guaranteed prompts.** A tool set to `"ask"` prompts before every call, in Auto mode too. Set it before devices update.

**Comment 5: mods depend on this policy.** Claude Desktop refuses a mod's own calls to built-in write tools, even in Auto mode, unless `toolPolicy` allows the tool.